While writing the token endpoint for a ferry line's scheduling tools, a developer needs a list of what makes an incoming signed request from an agent genuine. The request carries a workload authorization grant, a JWT that a self-hosted Claude Managed Agents deployment signs and trades for an access token. His OAuth authorization server validates the token itself like this, on each request:

- The signature is `RS256`, `ES256`, `ES384`, or `ES512`, under the key set that he trusts for the `iss` claim.
- The `typ` header is `oauth-wag+jwt`.
- `aud` holds his server's own issuer URL.
- `exp` hasn't passed.
- `jti` is new, so a grant seen before is refused.

Passing these doesn't finish the job. The server must also confirm that `iss` and `agent_id` name an agent that the operator listed, and that the agent is allowed the requested `resource` and `scope`.